An operations lead whose plan is expanding into a new state needs to learn which organization writes the regional Medicare policies there, and how to enter the state so that searches accept it. The CMS Coverage MCP connector has a tool for each question, both described in the Healthcare MCP Tool Reference of Anthropic's Prior Authorization Review Skill (`anthropics/healthcare`).

`cms_contractors` lists Medicare Administrative Contractors, the bodies behind the regional policies called Local Coverage Determinations, together with their jurisdictions. The list can be filtered by state or by contract type. `cms_states` lists the valid state codes for use in the other CMS tools. The operations lead can take the new state's code from `cms_states` and then filter `cms_contractors` by that state to see the contractors and their jurisdictions.